A help desk technician at a publishing house gets a ticket from an editor who says she tried to delete an old Claude.ai conversation and it is still there. The technician wants to know whether her request was ever made, and which conversation it was aimed at.

The Claude Compliance API activity feed records this case. When a request to delete a Claude.ai chat conversation fails, the feed holds an activity of type `claude_chat_deletion_failed` (the `ClaudeChatDeletionFailed` object). He can filter for that type:

```
GET /v1/compliance/activities?activity_types[]=claude_chat_deletion_failed
```

Each result has a `claude_chat_id` field naming the chat that the deletion targeted, in a form such as "claude_chat_01HX...", along with an `actor`. A conversation that was actually deleted shows up under a different type, `claude_chat_deleted`. The results are paginated, so he keeps paging until `has_more` is `false`.